**Briefing: what Claude Code's security reviews caught inside Anthropic**

*Background.* Automated security reviews arrived in Claude Code on August 6, 2025, in the form of a new `/security-review` command and a GitHub Actions integration. Both let developers ask Claude to identify security concerns and then have Claude fix them.

*Internal use.* In that announcement, Anthropic said it was using these features itself to help secure the code its team ships to production, including Claude Code itself. The company reported that since it set up the GitHub action, the action had already caught security vulnerabilities in Anthropic's own code and prevented them from being shipped. It gave two examples.

*Case one: remote code execution.* The week before the announcement, an Anthropic team built a new feature for an internal tool. The feature relied on starting a local HTTP server that was meant to accept local connections. The GitHub action identified a remote code execution vulnerability exploitable through DNS rebinding. According to Anthropic, the vulnerability was fixed before the pull request was ever merged.

*Case two: SSRF.* An engineer built a proxy system to enable secure management of internal credentials. Anthropic reported that the GitHub action automatically flagged the proxy as vulnerable to SSRF (server-side request forgery) attacks, and that the company promptly fixed the issue.